**Risk register: exposures that remain with Claude Tag read-only mode on**

Scope: a Claude Enterprise organization using the Claude Tag API (beta) with read-only mode on. The mode refuses a defined set of manual changes in claude.ai and Slack. Each entry below is something that it leaves open. A Bundle is the unit that gives Claude access in a channel.

**R1. Bundle contents change.**
*Route:* in claude.ai, an organization owner or a Claude Tag admin creates a Bundle or edits what one holds, which includes instructions, repositories, plugins, credentials, and domains. Some other people can make limited changes.
*Effect:* what Claude can use in a channel can change although no attachment was touched.

**R2. Access spreads through a channel rule.**
*Route:* a person sets a channel rule, which applies a Bundle in many channels at once. The mode doesn't cover these rules.
*Effect:* Claude gains that Bundle's access in a channel, so a review of locked attachments alone can miss it.

**R3. Workspace data is deleted.**
*Route:* someone uninstalls Claude's Slack app. The mode allows this, although it refuses a disconnect made in claude.ai.
*Effect:* the workspace can be disconnected and its data deleted.

**R4. A shared channel is set up where Claude is off.**
*Route:* Claude is added to a Slack Connect channel, one shared with another organization, and can't confirm that a full member of our organization added it. Elsewhere, adding Claude where it is off sets nothing up.
*Effect:* the channel can be set up and appear in the API's list of channels, storing the guest policy `restrict`.

For review meetings, R1 and R2 concern the access Claude has, while R3 and R4 start from actions taken in Slack.